Two engineers on a customer-support bot disagree about their numbers. One reports a short "TTFT" for their Claude API calls and the other reports a much longer one, on the same traffic.

They are probably timing different events, because the abbreviation, short for time to first token, is used both ways. In one sense it means the first token of any kind, including thinking. Many people use it for the first output after thinking, which is more precisely named time to first visible output: the first text or the start of a tool call. When the model thinks first, the second figure can be many seconds later than the first.

The code or logs settle the question. Each engineer should find where the timer stops, either at the first token of any kind or at the first usable output, and label the figure accordingly before comparing.